**Q: Does Claude Code keep a record of my conversation anywhere, or is it gone when I quit?**

It keeps one. Claude Code saves your conversation locally while you work. Every message, every tool use, and every result is written to a plaintext JSONL file under this directory:

```
~/.claude/projects/
```

That saved record is what makes three features possible: rewinding a session, resuming it, and forking it. Resuming continues the same session, and forking copies its history into a new one. In addition to the conversation file, Claude Code takes snapshots of the files that Claude edits.